After asking a new chess-analysis agent to run `hostname`, its developer went to lunch. On returning, she listed the pods to confirm where the command had run and found only the dispatcher.

The default cleanup accounts for this. On a Kubernetes install of self-hosted Claude Managed Agents, each session gets its own sandbox pod, and by default that pod goes away about 5 minutes after the agent's turn ends. Ask the agent to run `hostname` again, then list the pods promptly:

```bash
kubectl -n cma get pods
```

A pod named after the hostname in the agent's reply appears beside the dispatcher's pod.

The environment name matters here too. The Helm charts create an environment called `default`, and sessions start in it. Anyone reusing the quickstart's steps for creating an agent and starting a session replaces `compose-sandbox` with `default` when starting the session.